A short-term API key for Claude Platform on AWS (the Anthropic-operated Claude platform accessed through an AWS account) is a time-limited token generated from AWS credentials. It replaces a long-lived key provisioned in the AWS Console when a workload has to hand a credential to a separate process. Typical recipients are an LLM gateway, a serverless function, or a tool that supports bearer-token authentication but cannot perform AWS Signature Version 4 (SigV4) request signing.